**Q: My boss approved money for benchmarking our Claude latency options. That means we've settled the cost question, yes?**

That settles one of two. A measured latency search, which compares many latency changes to a Claude API workload on an eval, needs two separate spending decisions.

The first is the **budget for measuring**, in dollars and time. It covers either the whole plan or a smaller one with a statement of what is left out. The second is the **cost limit per task**, which is needed because the plan puts paid levers (changes that cost more) on the table.

A budget for measuring is not a cost limit per task. Your boss has funded the experiment, and you still need to ask how much each task may cost.